**Limits on what a file check shows the server (Inference hooks)**

A file check, a beta part of Inference hooks for Claude Enterprise organizations, normally sends a file frame to the organization's AI security server before an upload is stored or reaches Claude. Three situations skip the frame. Anthropic may refuse a file outright, as with one that exceeds the organization's size limit. It may let a file go ahead, as with one that no file check covers. And when content has to be sent but Anthropic can't read the file, the **Failure handling** setting determines the outcome instead.